Print PDFs with CMYK color and bleed serve designs that are going to a printer, and video files serve designs that move. Both outputs are claimed in the Claude marketplace listing of a plugin that gives AI agents such as Claude Code a design engine. The listing's wording is "Exports print PDFs (CMYK, bleed) and videos," and the plugin is CoDesign.